A constant such as 12 months may be typed into a formula, but other hardcoded numbers may not. That rule sits alongside several others on presentation: state units clearly ($ thousands, $ millions and so on), give key inputs and outputs named ranges, group rows so they collapse, use clear section headers, and apply professional borders and shading. Together they form the formatting standards for the Excel model built in Task 2 of the initiating-coverage skill in the anthropics/financial-services repository.